A paralegal at a craft brewery has spent an afternoon working with Claude on a letter telling a rival to stop copying the brewery's label, and now she wants to know where the finished Word file will land. She is using the cease-desist skill of the ip-legal plugin, from Anthropic's claude-for-legal GitHub repository, in send mode:

```
/ip-legal:cease-desist --send
```

The skill tells Claude to write the letter with the `docx` skill to `<matter-folder>/cease-desist/<slug>/draft-v<N>.docx`. When the work runs at practice level rather than inside a matter folder, the path is `cease-desist/<slug>/draft-v<N>.docx`. The file is formatted as a letter, and Claude strips the work-product header from it, because the outgoing letter does not carry that header. The .docx is written only after the user has engaged with the skill's pre-delivery gate.